Owen looks after automation for a dozen repositories. To avoid copying the same pipeline everywhere, he moved the job that runs Claude Code into one shared definition that the other repositories call. Since then, runs stop with this message:

```
Workflow validation failed
```

His setup matches the usual pattern. When Claude Code is used in GitHub Actions, the "Workflow validation failed" error typically occurs with reusable workflows, which is what his shared definition is. That link is typical rather than guaranteed, but it tells Owen where to look first. He should confirm that the workflow syntax is correct and that all required parameters are passed. Should the error continue after those checks, he can file an issue with his workflow configuration at github.com/anthropics/claude-code-action.